**Tracing an agent's write under `/mnt/memory/`**

When an agent changes a memory through the store's mounted filesystem at `/mnt/memory/`, the resulting memory version names the session and omits the API key that created that session. The record therefore answers who made the edit and leaves open who is ultimately responsible. To learn more about where the change came from, retrieve the session using the `sesn_...` ID on the version. In results from the Claude API's beta List Memory Versions endpoint, this kind of author appears in `created_by` with the type `session_actor`.